Six months ago a founder's team finished the elaborate support code around their AI feature, and today newer models make much of it look unnecessary. He hesitates to drop work that cost so much. Rule 4 of "The Claude Code guide for startups" (Michael Segner, August 20, 2026) addresses this under the name "Build for rebuilding." Its reasoning is that model capability keeps shifting underneath the featured teams, so they treated very little as permanent. AI was often at the heart of both what these startups built and how they built it. The guide reports that they discarded groundbreaking features and critical scaffolding the minute those became sunk costs. It adds that many of the organizations saw this constant rebuilding as part of their competitive advantage.